Every Monday, an analyst-developer at a subscription box company retypes the same table names into a Claude chat before asking for BigQuery reports. She wants to package that knowledge but is unsure what to include.

An Agent Skill, a `SKILL.md` instruction file that Claude reads when relevant, can hold it. The content comes from doing the work first. She completes one analysis with Claude using normal prompting and no Skill. Along the way she naturally supplies context, preferences and procedural knowledge, and she notes whatever she provides repeatedly.

Once the task is done, she picks out the context that would help similar future tasks. For a BigQuery analysis, that might be:

- table names
- field definitions
- filtering rules such as "always exclude test accounts"
- common query patterns

That list becomes the basis for asking Claude to create the Skill.